**Turning on remote MCP servers: pick one version**

Before Claude can call tools on a remote Model Context Protocol server through the Messages API, the request has to name a version of the beta MCP connector. Check what your platform accepts, then settle on one header only. The candidates share a prefix, `mcp-client`, and end in a date: `mcp-client-2026-11-21`, `mcp-client-2026-09-15` or `mcp-client-2025-11-20`. Listing several as fallbacks backfires with the first of these, since a second `mcp-client` header beside `mcp-client-2026-11-21` gets the request rejected with a 400 error.